An operations manager at a small design agency handles both new business and hiring. This month she has to find companies worth pitching and also locate people who could fill an open position, and she wonders whether one tool can serve both jobs.

The Claude marketplace listing for the Vibe Prospecting plugin names four uses: finding qualified leads, researching prospects, creating personalized outreach and identifying talent. All four, the listing says, are carried out directly within the chat.

Three of these cover her sales work in sequence. She can find qualified leads, research the prospects she picks, and then create outreach personalized to each one. The fourth, identifying talent, covers her hiring task. Vibe Prospecting supports each use by letting her search any company or professional for details such as roles, emails and phone numbers, all in the Claude conversation.